Template-plus-prefill is a two-part way to get consistent XML from Claude on models that support prefilling, which excludes Claude 4.6 and later and Claude Mythos Preview. The user turn carries the full XML template. The `Assistant` turn is prefilled, meaning started by the developer, with the template's opening:

```xml
<report>
    <summary>
        <metric name=
```

Claude resumes at the exact point where that text stops and does not repeat it, so its output begins:

```xml
"total_revenue">$842,567.00</metric>
```